An aquarium-supply shop produces species care guides in bulk from a Java service, and the owner now wants an option that Anthropic still ships as a beta. The service already uses the Message Batches API, which processes Messages API requests asynchronously at 50% of standard prices. In the Claude Java SDK, taking that job onto a beta feature involves four edits:

1. Call `client.beta().messages().batches()` where the code called `client.messages().batches()`.
2. Import `BatchCreateParams` and `BatchResultsParams` from `com.anthropic.models.beta.messages.batches`; their names stay the same.
3. Declare results with the `Beta`-prefixed classes, `BetaMessageBatch` and `BetaMessageBatchIndividualResponse`.
4. Call `.addBeta(...)` on the outer `BatchCreateParams` builder, not on `Request.Params`.

```java
import com.anthropic.models.beta.messages.batches.BatchCreateParams;

BetaMessageBatch batch = client.beta().messages().batches().create(BatchCreateParams.builder()
    .addBeta(betaName)
    .addRequest(careGuideRequest)
    .build());
```

Here `betaName` is the beta's string, and `careGuideRequest` is a `BatchCreateParams.Request` built from that same beta import.